A newly hired engineering manager wants an inventory of the packages of access her organization has defined for Claude in Claude Tag. These are Bundles, each of which can hold Plugins, GitHub repositories, credentials and domains. List Bundles, in Anthropic's beta API, returns them:

```
GET /v1/organizations/claude_tag/bundles
```

The organization's Bundles come back newest first by `created_at`, so the most recently created ones head her inventory. The listing has one gap she should note in her records: a Bundle that Claude Tag manages for itself does not appear in the results, so the response is not a count of every Bundle that exists.